**How to run a full modernization with the UI5 Modernization plugin**

These steps take an SAPUI5 or OpenUI5 application through the end-to-end workflow of the UI5 Modernization plugin.

**Step 1: Check the prerequisites.** The plugin requires a UI5 project that has a `ui5.yaml` file. It also requires a clean git working directory.

**Step 2: Decide how the work should be verified.** Three verification modes are supported:

- Full autonomous runs build and test automatically, with up to three self-remediation retries.
- Half autonomous runs build and test, with decision points for the user.
- Manual produces only a summary, and verification is done externally.

**Step 3: Consider browser testing.** For automated browser testing, the plugin can integrate Chrome DevTools MCP. This integration is optional.

**Step 4: Launch the workflow.** One command starts the full end-to-end modernization across all five phases:

```
/modernize-ui5-app
```

**Step 5: Review the commits.** The workflow does not bundle its changes into one commit. Every phase is committed separately, which is meant to make rollback easy.

**Step 6: Read the final report.** The workflow ends with a report that documents any issues requiring manual attention. Anything listed there remains for a developer to handle.